**`managed-agents-secure` reports and does not edit**

`managed-agents-secure`, a command in Claude Code's Claude API skill, produces a report and leaves the configuration of a Claude Managed Agents (beta) agent exactly as it found it. The report has two parts. One names every setting that should change and gives the value recommended for it. The other lists questions that only you can answer. Applying any of the recommendations remains your job after the command finishes.

```text
/claude-api managed-agents-secure
```